Server-side rendering (SSR) problems appear in a Next.js app when the line `import ZoomVideo from '@zoom/videosdk';` sits at the top level of a module, according to the partner-built Zoom plugin for Claude in Anthropic's knowledge-work-plugins repository. Its framework reference recommends adding the `'use client'` directive or loading the package with `dynamic(() => import('@zoom/videosdk'), { ssr: false })`. The cause, which the reference flags as critical, is that WebAssembly is in use and the code may run only on the client. The package affected is the web Zoom Video SDK.